**Checking that Claude Code can find a language server**

Before installing a code intelligence plugin, verify that its language server binary is reachable from the same shell that will launch `claude`. For the TypeScript server, running `which typescript-language-server`, or `Get-Command typescript-language-server` in PowerShell, performs that check. What the check confirms is that the binary is on that shell's `PATH`, which Claude Code requires. If the binary isn't installed yet, the install command is in the README of the plugin for your language.